Customer-owned storage for Enterprise Frontier Safeguards (EFS, in beta) on Claude Platform keeps a workspace's Sealed Safety Data in an Amazon S3 bucket in your own AWS account. That bucket must not also be used for Enterprise Frontier Safeguards on Amazon Bedrock. An organization running EFS in both places uses a different bucket for the Amazon Bedrock setup.